# A letter to a new teammate about tool permissions

Welcome. Before you define your first agent in Claude Managed Agents, here is what I wish I had known about permission policies, the settings that control which tool calls run.

Start with the defaults, because they are uneven. In the API, the agent toolset and custom tools begin at `always_allow`, meaning nothing checks them, while MCP toolsets begin at `always_ask`, meaning each call waits for approval. Amazon Bedrock has its own rule: an agent toolset or MCP toolset sent with no policy receives `auto`, or `always_ask` where `auto` isn't available.

When you pick a policy yourself, reach for `auto` on most tools. Switch to `always_ask` whenever a person has to sign off on each call, because `auto` can let a call run with nobody approving it. Give an MCP server `always_allow` only if you trust it. If the agent shouldn't have a tool at all, disable that tool; a policy only governs when an enabled tool runs.

Custom tools need extra care. Our application executes them itself, and policies apply to them too, so our code should check a call's outcome before running the tool.

Last, the status of the product. It is in beta under the header `managed-agents-2026-04-01` on the Claude API, Amazon Bedrock (with some different behavior), Claude Platform on AWS, and Claude Models on Google Cloud (Anthropic managed). Zero data retention (ZDR) doesn't cover it, apart from self-hosted Managed Agents under Legacy ZDR. Sessions are stateful resources, and their transcripts stay until we delete them.